Adhering to its responsible AI principles would take Cox Communications extra work with other model options, whereas much of what is needed arrives out of the box with Anthropic. That claim comes from Cox Head of AI Eric Pace, who said comparisons run by the company's own teams support it. Speaking from his experience, Pace told Anthropic: "I've never seen anybody say, 'I was using Claude and I found this other model was better.'"